**A conversation about a review queue for Claude-moderated comments**

Two engineers on a community app were planning what to do with comments that are troubling but not clearly removable.

"Right now a comment is either blocked or published," the first said. "The community team wants something in between."

The second replied that moderation with Claude does not have to be binary. "We define several categories that stand for levels of risk, and those levels become our dial for how aggressive we are. We could block high-risk queries automatically. A user who piles up many medium-risk ones gets flagged for a human reviewer."

"What produces the level?"

She pointed to `assess_risk_level`, a function in Anthropic's Python example for content moderation. It receives a message and the list of unsafe categories, asks Claude to evaluate the risk, and hands back three values. She wrote the calling side:

```python
risk_level, violated_categories, explanation = assess_risk_level(
    comment, unsafe_categories
)
if risk_level == 3:
    print("High risk: block")
elif risk_level == 2:
    print("Medium risk: count toward human review")
```

"In that example 3 means high risk and 2 means medium," she added. "The routing is our own code."

"And how do we learn whether the verdicts are any good?"

"Content moderation is a classification problem, since each comment is assigned to a class. The classification recipe in the Claude Cookbook outlines techniques that we can apply to determine the accuracy of the system."